`JSONRPCResultResponse` represents a successful, non-error response to a request in the Model Context Protocol (MCP) schema, version 2026-07-28. All three of its fields are required: `jsonrpc` with the value `"2.0"`, `id` of type `RequestId`, and `result` of type `Result`. It is one of the two members of the `JSONRPCResponse` union, the other being `JSONRPCErrorResponse`.

```typescript
interface JSONRPCResultResponse {
  jsonrpc: "2.0";
  id: RequestId;
  result: Result;
}
```